Stepping down is the recovery technique for fallback credit, a Claude Platform beta (header `fallback-credit-2026-07-01`) that bills a retry on another model at cache read prices when the retry carries the refusal's token. If the Claude API rejects such a retry with a 400 error, the application sends a simpler retry, and a simpler one after that if needed, so that the user still gets an answer. The steps stop before any retry that would run server tools a second time. Rejections are uncommon, because most retries redeem the token the first time.